**Separate cards or one blob: reading the symptom**

Opening one transcript in the full hill-climb report is a quick health test for an eval runner's output. Separate cards, one per conversational turn, indicate that the trace was written properly. An undivided mass of text indicates that it was not. The format that the claude-api skill's `/claude-api hillclimb` reports expect is a JSON list of `{role, content}` turns, and users of the lite builder can verify it by following a trace link and inspecting the file.